An engineering manager, Lena, must write a project plan for automatic sorting of support requests. Her draft has a single task, "write a prompt", and she suspects that it leaves out most of the work.

The Claude Cookbook guide "Classification with Claude" (May 19, 2024) offers a four-step structure for a classifier built on a large language model. First comes data preparation: training data to build the system and test data to assess it. Second is prompt engineering, the design of a template that fixes the structure and format of each classification prompt. Third is implementing retrieval-augmented generation (RAG), in which a vector database supplies relevant training examples for each query. The fourth step is testing and evaluation, which compares predicted categories with expected ones. Lena can turn these four steps into her milestones, in that order.